**Ten minutes and one use**

Someone starts linking their Claude organization to your app, but reaches the approval page 15 minutes after you made the pushed authorization request. They see an error there, and their browser stays put instead of returning to your redirect URI. The same thing happens on a second attempt with a value that was already spent. Both failures trace to the `request_uri` in linked billing (Claude Platform OAuth, beta), which is valid for 10 minutes from its creation and for one use only.